**An on-call conversation about failing transcript reads**

Two engineers at a Claude Enterprise organization that uses customer-managed encryption keys are looking at an alert from their Compliance API exporter, which reads local sessions (conversations run on users' machines).

**Priya:** The messages endpoint, `GET /v1/compliance/apps/sessions/local/{session_id}/messages`, is returning 503. Listing works, and so does retrieving a session's metadata.

**Tomás:** Check our key first. Local transcripts are encrypted under it and normally come back as usual. While it's disabled, revoked, or unreachable, the affected message pages give 503 Service Unavailable in place of content. List and metadata calls aren't touched by that.

**Priya:** I expected those messages to be marked `not_captured`.

**Tomás:** They never are in this case.

**Priya:** Suppose the list call failed too?

**Tomás:** The three local endpoints return 503 while listings or captured content are temporarily unavailable. A 404 with the message `Local sessions are not available.` on all three means something else: the parent organization doesn't have local sessions available.

**Priya:** One more oddity. I opened a Claude Code session thirty seconds ago as a test, and it isn't listed.

**Tomás:** Give it time. Sessions and messages go through a short processing delay, typically minutes, so an immediate miss doesn't prove it went uncaptured.

**Priya:** Should I restart the collector on my laptop?

**Tomás:** There isn't one. Anthropic records the conversation server-side when its requests reach the Claude API, with no software added to the device and no data beyond those requests. That's also why the transcript will show what you asked Claude and what it returned, not what happened on your machine. Files and network activity appear only through tool calls and results, and anything that never reached the API won't be there.